Suppose one teammate asks Claude for something in a Slack channel and then steps away. A colleague can read the full exchange, redirect Claude, or resume where things were left, because a channel has one Claude that everybody works with. Nothing in that exchange is hidden from other channel members. This is how tagging @Claude in a channel behaves under Claude Tag, which Team and Enterprise organizations can use in beta.